A bare pass or fail says little unless the reader can see what was wanted and why the grader decided as it did. For that reason a custom results page for an eval hillclimb on a Claude app, separate from `report.html`, sets the case's expectation and the grader's reasoning beside the grade. If the tested app can read the flow directory that holds the page, the expected answers stay off it. For held-out test-split cases, the judge explanation is linked instead of embedded.